Paying for review passes after the checks already pass is a cost of running Claude Sonnet 5.5 at `xhigh` or `max` effort. Coding tests at `max` showed that one instruction ended reviewer subagent launches and lowered session cost by roughly one third, with quality unchanged. Its limit is that self-started reviews by the main agent become less frequent and do not disappear. The instruction goes in the system prompt:

```text
When the work the user asked for is done and its checks pass, stop and report. Don't start extra rounds of review or hardening on your own, and don't launch reviewer subagents unless the user asked for a review. If you think a deeper review is worth doing, say so at the end.
```